**Q: When Claude turns a task into a skill with build-agent in Anthropic's Small Business plugin, what stays fixed and what changes per run?**

The sequence, the sources and the rules stay fixed, while details such as the month, the carrier and the counts vary. The build-agent skill's gotchas file warns against hardcoding the example: a skill built around one specific run works exactly once, gives nonsense the next month, and the owner never opens it again.

Its bad version:

```
Pull the Continental commission file for June and match against the
34 policies booked.
```

Its good version:

```
Pull the current month's carrier commission file from the statement email.
Match every line against policies booked in the CRM for that period.
```

The second names no particular carrier, month or policy count.